The Rivet Reference Map is a reference file in the rivet-sdk skill of the partner-built Zoom plugin for Claude, kept in the GitHub repository anthropics/knowledge-work-plugins at `partner-built/zoom-plugin/skills/rivet-sdk/references/rivet-reference-map.md`. Its subject is `@zoom/rivet`, Zoom's Rivet JavaScript package. The file has four parts: links to the canonical documentation, the list of modules from the TypeDoc index, the key API shapes for events and endpoints, and links to sample and source repositories for validation.